When afternoon lift hours change, a ski-resort concierge bot rewrites the description of its booking tool in conversations that are already under way. Two symptoms follow: nothing is read from cache on the next turn, and some requests fail outright.

Both trace back to the edited tool definition. The Claude API prompt cache is a prefix hierarchy, `tools` → `system` → `messages`, where a change invalidates its own level and everything after it. Since `tools` is first, modifying a definition invalidates the entire cache: tools, system and messages.

The failures arise on models with preserved thinking. There, editing the tools also invalidates the thinking blocks that come after the edit, and a request that sends those blocks back can get a 400 error. To avoid the error, the bot should leave the existing `tools` array as it is and change tools or instructions by appending a message.